An organization preparing to attach a customer-managed encryption key (CMEK) should first hold Anthropic's approval for Access Transparency, which records views of its covered content by Anthropic employees. Approval and activation are separate: holding the approval alone leaves the feature off. There are two routes to being approved. One is a request to the Anthropic account representative. The other needs no separate request, because the approval comes with Enterprise Data Controls and with Enterprise Frontier Safeguards.